**What does the Claude Code security review GitHub action actually do when someone opens a PR?**

Once it has been configured, the security review GitHub action for Claude Code triggers automatically on new pull requests. It reviews the code changes in the pull request for security vulnerabilities. Any concerns it finds are posted as inline comments on the PR, and those comments include recommendations for fixes. Anthropic introduced the action on August 6, 2025, together with the `/security-review` command, which a developer runs by hand in the terminal before committing code.